**Do I upload our customer roster to Anthropic so they can tell me who qualifies for ZDR?**

With the list method, the comparison runs on your side. One way to check your customers ("end customers") against Anthropic's criteria for zero data retention (ZDR) is to match them against Anthropic's eligibility list on your own systems. To prepare, build a list of your end customers that includes two details for every company: its legal name and its primary domain. You receive Anthropic's list only after your company accepts the Platform Zero Data Retention terms. The check covers certain models, and a company on the list is eligible only if it also has a direct agreement with you.